**Recognizing a Slack workspace record in the Claude API**

A JSON object with `"type": "slack_workspace"` and a nested `workspace_id` looks like this in part:

```json
"slack": {
  "workspace_id": "workspace_id"
},
"type": "slack_workspace"
```

Next to `slack` and `type`, the example record has an `id`, two timestamps named `created_at` and `updated_at`, a `settings` object, and a `sources` object naming the settings level of each value. This set of top-level fields is the example response of Get Slack Workspace, the beta Claude Tag endpoint at `GET /v1/organizations/claude_tag/slack_workspaces/{id}`.